**Help with push, email and SMS configuration for OneSignal**

Apple APNs keys, Firebase Cloud Messaging, web push, email DNS records and SMS senders each involve console steps that the developer works through when onboarding an app onto OneSignal. In Claude Code, Claude can guide the developer through those steps and then upload whichever keys it can. The skill responsible is called `credentials`, and it comes with the OneSignal plugin.